Staff at Elena's architecture firm complain that Claude won't put drawings into their connected storage app or fetch specs from it. Elena is an Owner on the firm's Team plan.

They need file transfers with connectors (beta). On Team and Enterprise plans, sending and saving are both off by default, and Owners and Primary Owners can turn on one or both:

1. Go to Organization settings > Connectors.
2. Under File transfers, turn on "File uploads to connectors," "File downloads from connectors," or both.
3. Ask users to start a new chat or Claude Code session.

Each setting applies to the whole organization, and connector tools that Elena has blocked stay blocked. For chats, members also need "Chat and Cowork unified," found in Organization settings > Capabilities. Some organizations, such as those using an IP allowlist, can't use file transfers.